`ClaudeOrganizationSettingsUpdated` is one of the activity objects that the Claude Compliance API can return in the `data` array of `GET /v1/compliance/activities`. It records changes to an organization's settings in an array called `updates`, which holds one object per changed setting. Every update object has a `type` field that names the setting and defaults to that setting's identifier. The new value is in `current_value` and the old value is in `previous_value`, and both fields are optional and may be null.

```json
{
  "type": "claude_code_routines_enabled",
  "current_value": true,
  "previous_value": false
}
```